**`AADSTS7000218` with the local Microsoft 365 connector**

`AADSTS7000218` says that the request body must contain client_assertion or client_secret. For the local Microsoft 365 connector in Claude Desktop on 3P, the cause is that **Allow public client flows** is set to No on the local-mode app registration, the Entra app dedicated to the connector. Brokered token requests are then classified as confidential. Set **Allow public client flows** to **Yes** to fix it.